**Q: Our closed work orders often show one lumped hours figure. Presumably quote-build estimates a setup share from that and spreads it over the quantity breaks?**

It does not. The quote-build skill in Anthropic's Claude for Manufacturing plugin keeps setup and run hours separate at every quantity break and at every rung of its hours ladder. That ladder ranks where hours come from, best first: a routing for this part and revision, closed-job actuals, geometry-derived hours from the confirmed estimate, and first principles.

Where a record gives only a lumped total, the split between setup and run is unknown. Claude is instructed to say so and never to re-amortize that total. For the break arithmetic, it uses the highest rung that does carry a split.